Client-generated task IDs make client code simpler, according to SEP-1686, the Model Context Protocol (MCP) Tasks proposal created on 2025-10-20. Because the client already holds the ID, it does not need to parse the initial response to extract a server-assigned identifier before polling for task status, nor correlate that response with an identifier. The proposal finds this particularly valuable in asynchronous programming models, where the client may want to store the task ID before any response arrives. SEP-1686 is preserved as a historical record of the experimental tasks feature in the `2025-11-25` specification.